**Connected workspaces list: status Active**

The **Connected workspaces** list in Claude Tag's Slack settings shows the result of pairing a Slack workspace with a Claude organization. It sits on the **General** tab of **Claude's access > Channels > Slack**. A workspace that has been paired successfully appears in this list with the status **Active**. The same workspace also gets a row on the **Channels** tab.